**Q: My understanding is that G2 pitches its Claude plugin as helping with account prioritization and outreach, not only market research. Have I got that right?**

Yes. In its Claude marketplace listing, G2 says teams can use the G2 MCP server to automatically prioritize accounts and personalize outreach. The listing adds two more uses: informing messaging and uncovering market trends. It sums these up as "turning trusted, first-party buyer data into action," where "trusted" and "first-party" are the listing's own description of the data. The server itself is the plugin that brings G2's real-time Buyer Intent and review insights into AI workflows.